# Worked example: reporting a rate-limit failure in an MCP task

A server supporting the Model Context Protocol (MCP) Tasks Extension has turned a `tools/call` into a task, an asynchronous handle that the client polls with `tasks/get`. The rules here come from SEP-2663, a Final proposal created 2026-04-27 that does not reflect later protocol changes. While the tool runs, the request ends in a JSON-RPC error because an API rate limit was exceeded.

**Step 1: pick the status.** A JSON-RPC protocol error during execution moves the task to `failed`.

**Step 2: attach the error.** The `error` field is required (MUST) and holds the JSON-RPC error itself. This example uses `-32603`, Internal error, the same code that servers MUST use for internal errors at the protocol level.

**Step 3: add diagnostics.** A `statusMessage` explaining the failure SHOULD be present. Error messages in general SHOULD describe the cause.

The SEP's example response looks like this:

```json
{
  "jsonrpc": "2.0",
  "id": 4,
  "result": {
    "resultType": "task",
    "taskId": "786512e2-9e0d-44bd-8f29-789f820fe840",
    "status": "failed",
    "createdAt": "2025-11-25T10:30:00Z",
    "lastUpdatedAt": "2025-11-25T10:40:00Z",
    "ttlMs": 3600000,
    "statusMessage": "Tool execution failed: API rate limit exceeded",
    "error": {
      "code": -32603,
      "message": "API rate limit exceeded"
    }
  }
}
```

The failed task, including its `error`, sits inside the response's `result` object and not at the top level. This follows from the rule that `tasks/get` delivers precisely what the original request would have produced. Had the tool returned a result instead, even one with `isError: true`, the task would be `completed` and its `result` field would contain that result.